Each time the support agent at a subscription company mishandles a new kind of request, the operations manager opens its long opening instructions and adds another paragraph. He asks a colleague whether there is a better place to make ongoing changes. Vercel's view points to skills. Andrew Qu, Vercel's Chief of Software, told Anthropic that of the four things making up an agent (tools, the initial system instructions, skills, and channels for communicating with it), skills are probably the biggest thing people customize. "The system prompt will be dense, but the way people actually iterate, we think, is by adding and removing skills," he said. Qu was discussing eve, the agent framework he said Vercel was releasing, in which skills are a core piece.